# Code Review: Registering an MCP App UI Resource

A developer submitted this JavaScript change to `server.mjs` to serve the HTML for an MCP App, the interactive UI that an MCP server renders inside a Claude conversation. It uses `@modelcontextprotocol/ext-apps` 1.7.5. `DICE_UI` is `'ui://quickstart/dice'`, and `DICE_HTML` is markup whose module script imports the browser client `App` from `unpkg.com`.

```js
  registerAppResource(server, 'Dice view', DICE_UI, { description: 'Interactive view for roll_dice' }, async () => ({
    contents: [{ uri: DICE_UI, mimeType: RESOURCE_MIME_TYPE, text: DICE_HTML }],
  }));
  return server;
```

**Placement and signature: approved.** The call sits in `buildServer()` before the server is returned. Its arguments follow the expected order: server, resource name, `ui://` URI, metadata with a description, then the async callback returning `contents`.

**Content fields: approved so far.** `uri` repeats the resource address, `text` carries the HTML to render, and `mimeType` uses the exported `RESOURCE_MIME_TYPE`, whose value is `text/html;profile=mcp-app`, the type that an MCP App resource must have.

**Missing `_meta`: change requested.** The entry lacks its fourth field, the UI metadata that holds the content security policy (CSP). A host renders the HTML in a sandboxed frame that, by default, executes only inline scripts and scripts from its own origin. As written, the `App` import from `unpkg.com` would be blocked. The corrected entry is:

```js
    contents: [{
      uri: DICE_UI,
      mimeType: RESOURCE_MIME_TYPE,
      text: DICE_HTML,
      _meta: { ui: { csp: { resourceDomains: ['https://unpkg.com'] } } },
    }],
```

The `csp` object belongs on the content entry itself, next to `text`.

**Before production: follow-up.** The client script should then be served from the team's own origin or bundled into the HTML, with `resourceDomains` naming only that origin.